**`description` versus `system` on a research worker**

`description` and `system` do different jobs on a worker agent in a Claude Managed Agents (beta) multiagent session. `description` states what the worker is (fast, low-cost, read-only) and how to brief it (one well-scoped question). `system` is the worker's own narrow instruction: answer exactly the question given, and report concise findings with a source URL or file path for every claim. Both are arguments of the Python SDK's `client.beta.agents.create`, shown here without `tools`.

```python
worker = client.beta.agents.create(
    name="Web researcher",
    description="Fast, low-cost, read-only researcher. Give it one well-scoped question; it searches, reads, and reports findings with sources.",
    model="claude-haiku-5-5",
    system="Answer exactly the question you are given. Search and read as much as you need, then report concise findings with a source URL or file path for every claim.",
)
```